**Q: I'm new to MCP. How does a client find out what a server can do for it, and what does each entry in that list look like?**

In the Model Context Protocol (MCP) 2026-07-28 schema, the client sends a `tools/list` request, and the server's result contains a `tools` array. Every element of that array is a `Tool` object, which is the definition of a tool that the client can call. A result holding one tool looks like this:

```json
{
  "resultType": "complete",
  "tools": [
    {
      "name": "calculate_sum",
      "description": "Add two numbers",
      "inputSchema": {
        "type": "object",
        "properties": {
          "a": { "type": "number" },
          "b": { "type": "number" }
        },
        "required": ["a", "b"]
      }
    }
  ],
  "ttlMs": 300000,
  "cacheScope": "public"
}
```

Here the single `Tool` tells the client that `calculate_sum` exists and which arguments it expects.